# Code review: three entries in a Claude Code subagent's `tools` list

The definition under review is a Claude Code subagent that sets `background: true` and lists three entries in its `tools` field: `mcp__reports`, `CronCreate` and `Agent`. The connected MCP server exposes tools such as `mcp__reports__v2__get_totals`. If all three entries fail together, Claude Code refuses the launch with "Agent would be spawned with zero tools".

**`mcp__reports`.** The server's name, as its tool names spell it, is `reports__v2`. The entry as written names a server called `reports`, so the subagent receives none of the `reports__v2` tools. Write `mcp__`, then the whole name, then `__*`:

```text
mcp__reports__v2__*
```

**`CronCreate`.** Background subagents keep a smaller set of built-in tools, and `CronCreate` is among those dropped, so the error would report it as not available to subagents. Background is also the default, which means deleting `background: true` is not enough. Either remove the entry, or keep the tool by removing `background: true` first and then letting Claude wait for the subagent. A subagent that Claude waits for runs in the foreground and keeps the tool.

**`Agent`.** Claude Code withholds this tool from a subagent at the subagent depth limit. A list with only `Agent` in it would resolve to nothing at that limit. The fixes are to raise the limit or to give the agent at least one other tool.

**General request.** Check each entry that the error names against the tools available to subagents, and drop entries for tools the session lacks, such as MCP tools from a server that isn't connected. If no restriction is needed, delete the `tools` field, which gives the subagent every tool available to subagents.